Arjun writes a code-review bot with the TypeScript Agent SDK and keeps a hand-typed list of model names for its switcher. One entry is wrong, and choosing it makes `setModel()` fail with `Model '...' not found`. He assumes he must tear down the session and start over.

No restart is needed. In the Agent SDK, `setModel()` fails with this message when Claude Code can't confirm that the named model exists, and the session keeps running on its previous model. The bot can report the failure to the user and continue the review.

The hand-typed list is the weak point. In the TypeScript SDK, `supportedModels()` lists the models the session can switch to. Arjun can fill his switcher from that call and pass one of those models to `setModel()` instead of maintaining the names himself.